**After I set a plugin's installation setting, what comes back? I'd like to store the setting's ID for later.**

There is no ID to store. Set Plugin Installation Setting (`POST /v1/organizations/plugins/{plugin_id}/installation_settings/{target}`) in the Claude Enterprise Plugins API returns a `PluginInstallationSetting` object, the setting that an organization-owned Plugin holds for one target. It is addressed by the Plugin's ID together with the target, so keep that pair. An example 200 response:

```json
{
  "created_at": "2026-03-14T09:26:53.589793Z",
  "installation_preference": "auto_install",
  "plugin_id": "plugin_01JyHfbRkZvD1gW7oTqXc3Ne",
  "target": {
    "type": "organization"
  },
  "type": "plugin_installation_setting",
  "updated_at": "2026-03-14T09:26:53.589793Z"
}
```

The `type` field, `plugin_installation_setting`, identifies the kind of object.